To get a draft report that opens coverage of a company and weighs the bull (optimistic) and bear (pessimistic) cases, a Claude user can follow a sample request from the plugin marketplace: "Draft an initiating coverage report for Shopify with a bull/bear framework". That wording is the example supplied for the Initiating Coverage use of the Equity Research plugin.